An organization that has built a Model Context Protocol (MCP) server and wants it more broadly available has a route for that: it can submit the server to Claude's Connectors Directory. MCP is the open standard from Anthropic for connecting AI applications with tools and data sources, and a server built on it appears to Claude users as a connector.